**Security wants no inspection exemptions at all. What does that mean for our MCP tunnel?**

It means choosing "inspect all connections" for your Claude Enterprise MCP tunnel, which is acceptable only if you trust the forward proxy with both tunnel tokens: the setup token and the connect token. If you don't, avoid this option.

Two consequences follow. The forward proxy needs WebSocket settings. And after the tunnel client's image trusts the proxy's certificate authority, the proxy is able to send requests of its own to your MCP servers, so require OAuth on each one. Revoke the setup token after setup, since a holder of both tokens can impersonate `mcp-proxy`.